At the team level, the Claude Code Analytics API helps with productivity analysis, cost tracking and adoption monitoring. Daily records let an organization follow individual and team productivity metrics over time. Estimated costs per model, given in US cents, make it possible to watch spending patterns and allocate costs by team or project. The same data identifies which teams and users get the most value from Claude Code. Subscription-plan sign-ins are not part of these records.